Two new files result from drafting a protocol's foundation: a waypoint file, saved for later steps, that holds the title page and Sections 1-6, and a separate file that tracks protocol metadata. Getting there involves reading four things (intervention metadata, clinical research summary, NIH template, shared guidance), producing the title page, and synthesizing intervention-specific text for the first six sections. The subskill that does this is Step 2, Clinical Protocol Foundation, within the clinical-trial-protocol skill for Claude Code in the GitHub repository anthropics/healthcare.